**Sentry's project `stats/` endpoint**

The project `stats/` endpoint of the Sentry REST API returns event counts over time, according to the `sentry-api` skill reference in Anthropic's claude-tag-plugins repository.

```
GET /api/0/projects/{org}/{project}/stats/
```

Here `{org}` and `{project}` are slugs. The endpoint takes four parameters: `stat`, whose value is `received`, `rejected` or `blacklisted`; `since`; `until`; and `resolution`, whose value is `10s`, `1h` or `1d`.